**Q: I'll be reviewing these memos for my team. How is an ip-legal infringement triage memo laid out, and what goes up front?**

The memo template in the infringement-triage skill of Anthropic's claude-for-legal repository has six sections, in this order: Posture and scope, Factor analysis, Defenses and thresholds, What cuts which way — summary, Recommended next steps, and Citation verification. Posture and scope sets the context. It records the party posture (senior or accused), the right at issue (trademark, copyright, patent or trade secret), the jurisdiction, the legal framework applied with a citation to the governing test and statute, the statute of limitations or laches clock status, and the exhibits or evidence reviewed. The same layout applies in every mode of the skill.